A community theater's stage-management agent consults a master cue sheet that was attached so that it cannot be edited. The developer is surprised when a shell command from the agent alters the file on disk anyway.

The cue sheet is in a Claude Managed Agents (beta) memory store attached with `read_only` access. In a self-hosted sandbox, that setting guards against upload, not against local modification.

Three things are blocked. The worker's `write` and `edit` tools refuse to write under the store's directory, the worker uploads nothing from that directory, and the memory store endpoints reject writes made with the session's `secret` (`Secret` in C# and Go).

The local copy remains changeable through commands run with the `bash` tool, and through custom tools or MCP servers served from the sandbox, which run with the worker's permissions.